`BetaBase64PDFBlockParam`, `READ_MAX_BYTES`, `ProxiesTypes`, `Transport`, `AsyncTransport` and `ProxiesDict` are among the exports renamed or removed in `anthropic` Python SDK 1.x. The import location helps identify the SDK's own names. `ProxiesTypes` and `Transport` count when imported from `anthropic`, and `AsyncTransport` and `ProxiesDict` count when imported from `anthropic._types`. These 0.x imports need editing during the upgrade:

```python
from anthropic import ProxiesTypes, Transport
from anthropic._types import AsyncTransport, ProxiesDict
```